**Worked example: Optiver's 10-million-change migration from C to C++**

**The situation.** Almost all software at the trading firm Optiver is written in C++. One large options trading system was written in C, an older language, and for that reason it couldn't easily share code with the rest of the firm.

**The reasons to act.** Optiver chose to rewrite the system in C++. With a common language, teams could build on one another's work and stop maintaining separate versions of the same code. Engineers joining the firm would also meet one familiar language everywhere.

**The obstacle.** A manual rewrite would have meant years of repetitive edits.

**The method.** According to Anthropic's case study, the work was divided as follows:

- Engineers used Claude Code to build a tool that rewrote the code automatically.
- That tool made nearly all of the roughly 10 million line changes.
- Whenever tests caught a problem, coding agents fixed it.
- Agents did most of the code review, and engineers checked their work.
- A single engineer oversaw the whole project.

**The result.** The migration took several months. Optiver's estimate is that the same job would have needed several years just two years earlier. The case study adds that the firm now has a repeatable way to modernize its other large codebases.

**The assessment.** David Gross, Optiver's Head of Options Technology, said: "Claude Code made this migration possible. We would simply never have started such a massive project without it. To this day, this remains by far the largest codebase transformation we've undertaken."